**Q: How do I purge our stored Claude Desktop usage data?**

Open the Enterprise Admin Console and go to **Organization settings > Desktop 3P > Telemetry & updates**. Find **Stored usage data**, click **Delete** beside it, and confirm with **Delete usage data**. This removes the stored Claude Desktop usage counts and the records of Claude Code settings downloads, which log when Claude Code in a terminal, IDE, or script fetched your organization's settings.

One trace remains: Anthropic keeps a record of the deletion request itself, containing your organization's ID, the account ID of the administrator who asked, and the time. Turning off the **Report desktop usage to this organization** switch is a different action that stops reporting without deleting anything already stored.